**Step 4: Clinical Protocol Operations and Statistics**

"Clinical Protocol Operations and Statistics" is Step 4 of the clinical-trial-protocol skill in Anthropic's `anthropics/life-sciences` GitHub repository, defined in the file `references/04-protocol-operations.md`. It is a subskill, meaning one stage of the larger protocol-writing workflow, and it generates Sections 8-11 of a clinical study protocol. Those sections contain efficacy and safety assessments, adverse event reporting, a statistical analysis plan with sample size calculation, regulatory/operational considerations, and references, which complete the protocol.